# Questions about signing keys for the Access Transparency log

These answers concern checkpoints, the signed commitments of the Access Transparency transparency log (beta) served by the Claude Platform Compliance API.

**Is a key trustworthy because the verifier key set lists it?**
No. Base64-decode its `public_key`, take the SHA-256 yourself, and look for that fingerprint in Anthropic's Published key fingerprints table. Discard unlisted keys and keys with algorithms you cannot handle. For those that remain, the table also supplies the dates to keep.

**Which keys have to sign a checkpoint I fetch today?**
The table decides, by the date of the fetch. The contents of the key set do not alter the list. Keys with unsupported algorithms are excluded.

**What about ML-DSA-65?**
Leave that key off the required list before February 12, 2027.

**What happens on the day of a planned rotation?**
Either the outgoing or the incoming ECDSA key is required, according to which one the checkpoint names.

**A required key is missing from the key set. May I skip it?**
Reject the new checkpoint instead. The same applies when a required key has no signature line or its signature fails.

**My verifier supports none of the algorithms, so nothing is required. Does the checkpoint pass?**
It does not. A newly fetched checkpoint with zero required keys is rejected.

**Do these rules reach checkpoints that arrive with inclusion proofs?**
Yes. A proof that an event is in the log can come with a checkpoint unlike the one you hold. Its first line must equal `axt.anthropic.com/<your organization UUID>`, its signatures must verify, and a consistency proof must connect it to your history. Only then can you verify events against it.